**Q: So when the Claude launch for Microsoft 365 Copilot happened, it was just switched on for everybody automatically, wasn't it? I never saw anyone sign up for anything.**

It was not automatic. Claude in Researcher, Microsoft's reasoning agent, began rolling out on September 24, 2025 through Microsoft's Frontier Program, and it went to Microsoft 365 Copilot licensed customers who opted in. Building agents worked on a similar basis: users could opt in through the Frontier Program to try Claude in Copilot Studio. Anthropic's announcement also said that, to get started, an organization's admin could enable access to Anthropic models in the Microsoft 365 admin center.